**Q: Say a shopper wants a few things together for under $100. What stops the commerce-agents shopping agent from cheerfully claiming they all fit when they don't?**

The `search-discovery` skill in Anthropic's `anthropics/commerce-agents` repository has an instruction for this case. Before saying that several options fit under a figure, the shopping agent is to add up their prices.

When the sum is over the figure, the skill asks for two things. The agent gives the sum, and it offers no chip (an option offered for the customer to choose) for a bundle that the sum rules out. If three items cost $45, $40 and $30, the agent would state the $115 total and would not offer a chip for that three-item bundle against the $100 figure.